**How do I find out which error codes a given Claude API SDK method can return, and what to import for them?**

Start with the method's doc comment. It lists the class or constant for each error code that the method can return. If you want every code the Claude API defines rather than those for one method, look at `ErrorDetails` in the API reference.

Each class or constant is named after its code. For example, `enforced_spend_limit_reached` maps to `anthropic.EnforcedSpendLimitReachedError` in Python. The location is less predictable, because classes for other codes might sit in other namespaces. Instead of guessing an import path from one example, search the SDK's source code for the class name. Once you have it, add its branch ahead of any broader branch, such as one for an HTTP status.